A second team adopting GitHub Actions federation on the Claude API may find that the organization's issuer was set up earlier. That team's configuration for the Anthropic Terraform provider should adopt the issuer through import, keeping its present name as the `name` value, instead of declaring a fresh one to create. Also check which rules depend on it. If any has the `org:admin` scope, the Claude Console is where future edits to that `anthropic_federation_issuer` belong.